What a request does, and which resource it touches, decides how many times a minute an organization may send it to Claude Managed Agents (beta). Making a new vault, session or agent is allowed 300 times per minute. Anything else on those three resource types, a retrieve or an update for instance, gets 600 per minute. Any call on an Environment falls in a group capped at 60. These numbers are the Managed Agents RPM (requests per minute) limits, and each is scoped to the whole organization.